**Pull request review: "Lock down TLS on the egress proxy for Claude"**

*Author's summary:* Claude API traffic leaves through our egress proxy. This change (a) refreshes the pinned intermediate certificate for `api.anthropic.com`, (b) adds `secp384r1` to the listener that internal services connect to, and (c) disables all other curves. Tested by opening `https://code.claude.com/docs` in a laptop browser.

**Comment on (a): changes requested.** Delete the pin instead of refreshing it. Certificates for `api.anthropic.com`, `platform.claude.com` and `claude.ai` are moving to P-384 keys, and leaf and intermediate pins should come out altogether.

**Comment on (b): wrong side of the proxy.** For a proxy or gateway, the fix belongs on outgoing connections. Also consider which fix to apply. A handshake that fails with something like `wrong curve` can be solved by enabling TLS 1.3 or by enabling `secp384r1`, the P-384 curve. TLS 1.3 is the recommended choice, and the Claude API is going to require it in the future.

**Comment on (c): please revert.** Whichever fix we adopt is an addition. The TLS versions and curves that are active today stay enabled, since switching them off can break connections.

**Comment on the test: not representative.** The URL is right, because that host uses P-384. The path is not. A valid check uses the very client, proxy and TLS settings that carry our Claude requests, so run it from a production service through this proxy.

**Overall.** Rerun the test first. Most clients need no TLS changes, and if the handshake succeeds, this pull request may shrink to removing the pin.